**Q: I'm rolling out Claude Code to about sixty engineers. Can I control plugins centrally, or does each person decide for themselves?**

You can control them centrally. An administrator enforces Claude Code plugin controls for an organization through managed settings. There are five kinds of control:

- allowlisting or blocklisting marketplace sources (a marketplace is the catalog Claude Code fetches plugins from)
- force-enabling plugins
- turning off the `--plugin-dir` and `--plugin-url` flags and the `CLAUDE_CODE_PLUGIN_DIRS` variable
- limiting hooks to those from managed settings and force-enabled plugins
- stopping plugins from members' claude.ai accounts from loading in terminal sessions, with `syncClaudeAiPlugins`

These controls matter because an installed plugin can execute arbitrary code on a machine with that user's privileges.